Wanting to point Anthropic's alerts at a new server, a developer at a coworking-space network reran the request that had originally registered the URL, with the new address. Now the organization has two registrations.

The Admin API for organization webhooks (beta on the Claude API) uses `POST` for two jobs, and the path decides which. `POST /v1/organizations/webhooks` creates another endpoint. `POST /v1/organizations/webhooks/{webhook_endpoint_id}` changes an existing one's `url`, `name`, `description`, `enabled_events`, or `state`. On that same path with the `wep_` ID, `GET` reads the endpoint and `DELETE` removes it, which cleans up the extra one. All of these requests carry `anthropic-beta: webhooks-2026-10-07`. An Admin API key can make every one of them, while a personal or service account key needs the `admin` organization role to create, update, or delete.